**`SELF_HOSTED_AGENT_PROXY_STRIP_HEADERS`**

`SELF_HOSTED_AGENT_PROXY_STRIP_HEADERS` makes Claude Code's self-hosted Agent Proxy remove the listed headers, as the session sent them, from every request it decrypts. The check the proxy sends to Anthropic gets only the header's name. The destination host doesn't get the session's header, and neither does the request hook, the optional executable that can block or answer requests. A header that a saved credential sets still reaches the host.

```sh
SELF_HOSTED_AGENT_PROXY_STRIP_HEADERS=X-HTTP-Method*,X-Method-Override,X-Original-*,X-Rewrite-URL
```